**Two routes to a per-case score**

Whether `node` or `bun` is installed determines where a hand-written hillclimb results page, built with the `claude-api` skill's tooling, gets the score for each case. With neither runtime, the builder behind `report.html` can't run, and the page's script derives the scores from `results.jsonl` in the way the builder would. With either one, the builder goes first, and the scores are then read from the file it writes, `trajectory/scores.tsv`.